An IT administrator at a logistics firm, Hannah, has been asked to prepare the company for AI agents that work alongside staff. She has begun a spreadsheet of things to sort out first, but she assembled it from guesswork and is unsure where the first real steps should be.

Claude Academy's course "Building effective human-agent teams (beta)" has a part called "Getting your organization ready", which fits her task. It includes an "Organizational checklist" and a lesson named "Some practical ways to get started". Hannah can compare her spreadsheet with the checklist, then turn to the practical lesson when she plans her first moves. That lesson is the last one before the course quiz. The course is in beta, as its title states.